A data analyst has pulled a list of cloud-run Cowork sessions into a notebook and is searching the records for what people typed. She finds descriptive attributes for each session and no conversation text at all, and she suspects that her request was malformed.

The result is expected. In Anthropic's Compliance API, each remote session (a Cowork session running in an Anthropic-managed cloud environment) is described by a `RemoteListResponse` object. That object holds metadata for one session and carries session attributes only, not transcript content. It appears in two places: in the list response, and in the `session` field of the messages response.

To read a session's transcript, she calls the messages endpoint for that session:

```
GET /v1/compliance/apps/sessions/remote/{claude_remote_session_id}/messages
```

Because both responses use the same metadata object, the session attributes arrive there too, in the `session` field.